Presentations & Slides Design - Automations.app is a plugin listed in the Claude marketplace. Its listing says that it offers 23 original presentation design skills, written for PowerPoint, Google Slides and other decks. Among the named skills are executive-board-update-deck, marketing-strategy-deck, pitch-deck-story, presentation-brief, presentation-story-architecture and product-roadmap-deck, and the listing page carries an "Add to Claude" button.